**Briefing: who surrounds and owns the company in an S&P Global IB/M&A tear sheet**

*Subject.* The tear-sheet skill in S&P Global's partner-built plugin (GitHub repository anthropics/financial-services) has an Investment Banking / M&A reference that governs how relationships, owners and executives are handled in a company profile.

*Relationships.* Key Business Relationships draws on S&P Capital IQ relationship data and sorts it into four groups. Customers are the top 3-5 named clients. Suppliers are key vendors and technology providers. Partners cover strategic alliances, distribution and joint ventures (JVs). Competitors are the key competitive names. Each entry states the relationship type and adds a parenthetical descriptor, as in "JPMorgan — customer (enterprise analytics platform)", because a bare name without context isn't useful. In the reference's view, this material is strategically valuable and most competing tear sheets lack it.

*Owners.* The Ownership Snapshot is a compact block listing the top 3-5 institutional holders by ownership percentage and insider ownership as one aggregate percentage. For a company backed by private equity (PE), it names the sponsor, the acquisition year and the ownership stake. Should the tools return no ownership data, the snapshot is left out entirely, with no placeholders.

*Why ownership is shown.* The reference holds that ownership structure directly affects deal complexity. A widely held public company, a founder-controlled company and a PE-backed company each call for a fundamentally different deal approach.

*Executives.* A Management Team table is forbidden. No S&P Global tool returns executive data, a point tied to the skill's Data Integrity Rule 10, and the reference warns that management names taken from training data will be stale.